Access to the connectors listed as "CRM, CapIQ (read-only)" belongs to a single tier of the Meeting Prep Agent managed-agent template in Anthropic's anthropics/financial-services repository; the other two tiers have no connectors at all. The tier holding them works with the `Read` and `Grep` tools and stays away from untrusted material such as client-provided documents. It is named `profiler`.